**Q: I want to alert whenever a Claude Tag channel's settings are edited. A newer `updated_at` means a setting changed, doesn't it?**

Not necessarily. On the `anthropic_beta_claude_tag_slack_channel` resource of the Anthropic Terraform provider, the read-only `updated_at` is the time that Claude Tag's record of the channel last changed. It moves on every change to a setting, but it can also move when something changes that no response holds. A later value therefore tells you to read the channel again; it does not prove that a setting changed.

The timestamp also misses one kind of event: attaching or detaching a Bundle does not by itself move `updated_at`.